**What `/bg` preserves in Claude Code**

`/bg`, which moves a Claude Code session to the background, began preserving `--mcp-config`, `--settings`, `--add-dir`, `--plugin-dir` and `--strict-mcp-config` in version 2.1.143 (May 15, 2026), so backgrounded sessions kept their MCP servers and settings across respawn. In that release `/bg` and `←`-detach also preserved `--fallback-model`, letting backgrounded workers degrade to the fallback model on overload instead of hard-failing. Version 2.1.144 (May 19, 2026) extended both to directories added with `/add-dir`.